**Q: If I resume a Claude Code conversation and then rewind to a prompt from before the resume, my permission mode stays as it is now, correct?**

Correct for Claude Code 2.1.354 and later, with one exception. That release changed `/rewind` to keep the current permission mode when you pick a prompt from before a resume or from before a `/branch`.

The exception is plan mode. If the prompt you pick was a plan mode prompt, rewinding to it still turns plan mode on. The change is tied to issue anthropics/claude-code#104342 in the Claude Code GitHub repository.